**Combining CLAUDE.md, output styles, and hooks**

CLAUDE.md, output styles, and hooks are Claude Code features that can be used together. CLAUDE.md carries what Claude should know, such as a project's conventions, commands, and structure. An output style sets how Claude responds, meaning its role, tone, and format. A hook, which Claude Code runs itself at a lifecycle event, covers whatever has to be guaranteed. One project can use all three, each for its own job.